**Q: My Flutter app with Zoom video is acting strangely and I'm new to all this. Where should I even start looking?**

Start by confirming which Zoom surface the app actually uses. That is the first check in the Video SDK Flutter 5-Minute Preflight Runbook, which ships with the partner-built Zoom plugin for Claude in the anthropics/knowledge-work-plugins repository. The runbook calls this step confirming the integration surface.

Two things need to hold. The app should be a Video SDK custom session flow for Flutter, and not a Meeting SDK integration. Its UI and state should also be driven by session events rather than by meeting semantics. Only after this check does the runbook move on to credentials, lifecycle order and event handling.